Stored transcripts are what allow a cheap correction when an eval's grading proves faulty in the `/claude-api hillclimb` workflow, which improves a Claude-powered app against a fixed eval. If the rubric or the ground truth (the expected value) is wrong, fix it first. Next, run the judge again over the transcripts already saved from the baseline. The baseline is thereby re-graded in place, and the model is not called a second time for those cases. Complete this before round 1.